# Controlling what Claude Code can do: rules, modes, sandboxing, and guidance

Managed settings are how an organization enforces policy in Claude Code; they take precedence over a developer's local configuration. Four controls shape what Claude does during a session, and each works differently.

**Permission rules** apply to specific tools and commands, which can be allowed, asked about, or denied. The keys are `permissions.allow` and `permissions.deny`. Permission lockdown goes further with two keys: `allowManagedPermissionRulesOnly` limits which rules from developers' own settings apply, and `permissions.disableBypassPermissionsMode` disables the `--dangerously-skip-permissions` flag.

**The starting permission mode** is the mode in which a terminal session opens. Claude Code has a built-in one, and `permissions.defaultMode` lets an administrator choose another for developers' terminal sessions. An organization that doesn't want auto mode available removes it with `permissions.disableAutoMode`.

**Sandboxing** is filesystem and network isolation at the operating system level, with domain allowlists. Its keys are `sandbox.enabled` and `sandbox.network.allowedDomains`. It covers a different layer from permission rules. Denying WebFetch blocks Claude's fetch tool, yet `curl` and `wget` can still reach any URL when Bash is allowed. Bash sandboxing can limit the hosts those commands reach, although it isn't a security boundary.

**A managed policy CLAUDE.md** is a file placed at the managed policy path. It gives Claude organization-wide behavioral guidance, and it is guidance rather than a rule that the client enforces. A command that has to be blocked belongs in `permissions.deny`, while a convention that Claude should follow across the organization fits the CLAUDE.md file.